**Pricing and spend limits for unified Claude**

The unified Claude experience, which merges Chat and Cowork for Claude Enterprise, keeps usage-based pricing, and the spend controls an organization already has apply to it. Depending on the task, agentic work such as running code or creating files can use more tokens than a quick chat. Admins can set spend limits at the organization, group, and member level. Pooled group budgets give a group one shared monthly amount to draw from.